**Q: I assumed every worker in an orchestrator setup just writes a paragraph of ad copy. Can one produce something structured, like a datasheet?**

It can, and the sample run in the Claude Cookbook orchestrator-workers tutorial (December 19, 2024) shows it. There, an orchestrator LLM split a water bottle description request into subtasks and assigned one worker LLM the type technical-specifications. That worker answered with a Markdown spec sheet built from headings and bullet lists. Its sections covered materials and construction, environmental certifications, sustainability metrics, durability, physical dimensions, compliance testing and supply chain.

The worker prompt did not request Markdown or that outline. It passed along the task, the style and the guidelines, and asked for content inside `<response>` tags. The figures on the sheet are generated example copy, since the input supplied no such product data.